**I've got fields.json written for a PDF with no fillable fields and I'm itching to just run the fill. Is there anything the anthropics/skills pdf skill wants done first?**

One step comes between them: validation. FORMS.md, the pdf skill's form-filling guide, states in bold, "Always validate bounding boxes before filling". Bounding boxes are the rectangles in fields.json that mark where each label and entry area sits on the page. The command is:

```
python scripts/check_bounding_boxes.py fields.json
```

If the script reports errors, Claude is instructed to fix them in fields.json before proceeding to the fill step. This is Step 2 of the guide's procedure for non-fillable forms.